Four kinds of trial data are checked in full against original records in protocols written with Anthropic's clinical-trial-protocol skill: the primary endpoint, serious adverse events (SAEs), eligibility and informed consent. Data points outside that group are checked in a targeted way, for a sample of participants. The check is a monitor's comparison of electronic case report form (eCRF) entries with source documents, looking at whether they are accurate, complete and consistent. The skill, part of the anthropics/healthcare GitHub repository, calls this source data verification, or SDV.